**Where do I import `approve()` from? I saw it in a Managed Agents TypeScript snippet and can't find it in the SDK.**

You write it yourself. In Claude Managed Agents, the decision on a tool call marked `evaluated_permission === 'ask'` is client code, and `approve()` stands for your own function. It can ask a person or apply a rule you define, and its answer becomes the `result` of the `user.tool_confirmation` event:

```ts
await client.beta.sessions.events.send(session.id, {
  events: [{
    type: 'user.tool_confirmation',
    tool_use_id: event.id,
    result: (await approve(event)) ? 'allow' : 'deny',
  }],
})
```

Because the call is awaited, `approve()` can show a prompt and resolve when someone answers. When the client runs unattended, it should deny, so avoid a placeholder version that always returns `true`.